A consultant named Aiko is scoping a project for a cosmetics client that uses Bloomreach. The client wants to know what new things Claude can actually build there, as opposed to merely look up. Aiko needs a concrete list for her proposal.

She finds it among the tools of Loomi Connect, the Claude marketplace plugin that lets Claude work with Bloomreach Marketing and Search accounts. Its creation tools include these four:

- `create_email_campaign`
- `create_sms_campaign`
- `create_scenario`
- `create_discovery_experiment`

Her proposal should also record the conditions attached to writing. Loomi Connect creates Marketing campaigns and scenarios as drafts, and nothing goes live until it is activated in the Bloomreach UI. Search merchandising writes, in contrast, change the live search configuration immediately for site visitors. In every case Claude can only change what the signed-in Bloomreach user is already allowed to change under existing IAM permissions.